**A clearing prompt that ignores the refusal message**

Sometimes the prompt for clearing an attestation on the claude.ai Security posture page reads the same whichever comment-related refusal came before it. It warns that clearing is irreversible and removes any saved comment ("reason" when the value is Accepted risk), and it leaves out "Clearing also deletes any comment that couldn't be loaded." Three conditions together produce it: the control is automatic, the value is Accepted risk or Failed, and a note marks the attestation as not in effect because the check passes. This is the one exception among clear confirmations.